**Q: How do I ask a question once my LlamaIndex pipeline with Claude is built, and what sort of thing comes back?**

Call `query` on the query engine and print the result. The Claude Cookbook's Python notebook "RAG pipeline with LlamaIndex" (published March 1, 2024), which sets Claude Opus 5.5 as the LLM and holds an indexed Paul Graham essay in `index`, tests it this way:

```python
query_engine = index.as_query_engine(similarity_top_k=3)
response = query_engine.query("What did author do growing up?")
print(response)
```

The notebook's sample output is a prose answer based on the essay. It says the author worked on writing and programming outside school before college: short stories he considered awful, and first programs in 9th grade on an IBM 1401, using an early version of Fortran and punch cards.